**Are Security posture and Security Center two separate pages?**

*Brand new to claude.ai admin settings. One coworker says "check Security Center" and another says "open Security posture." I only find one of those in the menu.*

They mean the same page. In claude.ai, the menu item under **Organization settings** is labeled **Security posture**, and the page it opens is headed **Security Center**. The direct address is https://claude.ai/admin-settings/security-center.

The heading's name also appears in the page's own text, such as the **Turn off Security Center** action and the **Security Center is off** message. The menu's name is the one used for the **Security posture** row on a custom role's **Admin permissions** tab. You can see the page only if Security posture is available to your organization and one of your roles gives access.